A gym chain's developer needs an identifier for each regional child organization so that he can verify their Access Transparency logs, and he notices that the events he downloaded already carry an `organization_uuid` field. Copying it from there is the wrong move. `axt-verify`, Anthropic's verifier for Claude Platform's transparency log (beta), derives the origin it expects from the `--org` value, so that UUID must not come from the Compliance API responses being verified.

The Claude Console offers two places to find a child organization's UUID:

1. Switch to the child organization in the account menu at the bottom of the Console sidebar, then open the Organization page at `platform.claude.com/settings/organization`.
2. Look in the parent organization's list of organizations in the Console.

Pass that UUID with `--org` to the `axt-verify` copy that runs for that child.